**Productivity gains at Zencoder with Claude: how large, and what drove them?**

Anthropic's case study on Zencoder, a provider of AI agents for software engineering, describes the productivity gains as double-digit and gives no more precise percentage. It credits them to the Claude Code SDK, which the same case study also calls the Claude Agent SDK. The stated cause was enabling AI-first development on production codebases rather than only on prototypes. The case study frames this as extending AI-first development to real-life production code, where developers spend most of their time.